**`OTEL_LOG_TOOL_DETAILS=1` in the Claude Agent SDK**

`OTEL_LOG_TOOL_DETAILS=1` is an opt-in environment variable that adds three things to Claude Agent SDK OpenTelemetry exports. `claude_code.tool_result` events gain tool input arguments such as file paths, shell commands, and search patterns. The cost and token metrics gain real agent, skill, plugin, and MCP server names. `claude_code.tool_decision` events gain `classifier_category`, the policy or built-in rule that the auto mode classifier named when it blocked a call. Keep it unset unless the observability pipeline is approved to store this data.